**I've been using Claude Code by myself for one-off jobs. My understanding is that Anthropic's Foundations webinar also covers running several agents in parallel once you need more. Correct?**

Correct. One of the three learning topics in Anthropic's "Claude Code: Foundations" webinar is scaling from one agent to a fleet. It covers the move from solo one-off tasks, which is where you are now, to parallel agent teams as your needs grow. The same topic includes connecting Claude Code to existing systems such as Jira, GitHub and internal databases via MCP, and choosing a model for each job, with Opus for planning and Sonnet for daily execution.